**When Claude's tool use block comes back unfinished**

An unfinished tool use block in a Claude API response can tempt a developer to salvage the partial data, run the tool on the client, and continue the conversation with the results. That workaround was not the recommended one and risked errors or unexpected behavior, as the July 2, 2024 Claude Cookbook guide on retrieval augmented generation recorded for older Claude 3 models. The recommended route to the whole block was simpler: increase the `max_tokens` parameter.